A structural biologist linked her group's GPU server to Claude last month. Today the server is absent from the list of machines she can choose. A labmate's workstation does appear in his list but has stopped answering.

Both symptoms have the same fix in Claude Science (beta, paid Claude plans), where a connected server, lab machine, or cluster is called your own compute. Run the **Add compute** command on the affected machine again.

She should also check the sign-in on the server. It has to use the same Claude account and the same organization that she is using in Claude. If the server turns out to be on a different account, adding `--switch-account` to the end of the **Add compute** command changes it.